**Image digests as release markers on Docker Compose**

Image digests are the `sha256` values that each Claude Enterprise MCP tunnel stack release lists for its proxy image and its tunnel client image. On Docker Compose, they are how you tell which release is deployed. Open the `.env` file in the deployment directory, read the digests there, and match them to a release. A `tunnel-client` digest of `sha256:c2c8d7e0b49f5cd892d76e9912d87a7c543d929425637d7d2fa7a57d1444f94b`, for instance, was the one shipped in release 3.0.0 on December 15, 2026.